**How do I control whether my secret gets filled into headers or into the request body?**

Use `injection_location` under `auth.environment_variable` on the Anthropic Terraform provider's `anthropic_beta_vault_credential` resource. It defines where in an outbound request the secret value may be substituted, through two optional booleans. `body` substitutes when the placeholder appears in the request body, and `header` substitutes when it appears in a request header value. Their defaults depend on each other: with `header` set to `true`, `body` defaults to `false`, and with `body` set to `true`, `header` defaults to `false`.

```terraform
injection_location = {
  header = true
}
```